A purchasing clerk at a food equipment manufacturer needs a report on parts shortages and what they cost, and later a quality lead at the same firm wants to trace a shipment. Both want to know which part of their Claude setup handles such requests. In the MRPeasy plugin for Claude, that part is mrpeasy-data. This component is meant for any question, analysis or report that uses data from a connected MRPeasy account, including customer, manufacturing and purchase orders, inventory, low stock, shortages, costs, shipments and traceability. It depends on a connected account, so each person signs in with their MRPeasy account first. The plugin's access to the MRPeasy manufacturing ERP is read-only and limited to what each person's MRPeasy user rights allow.